Between 3 and 50 values is the cardinality that makes a categorical column a good dimension for slicing data. Such dimensions are one of five recommendations drawn from a column profile. The rest are numeric columns with meaningful distributions to serve as key metrics, time columns suited to trend analysis, natural groupings or hierarchies, and ID columns or foreign keys that could join to other tables. The recommendations come from `/explore-data`, a skill in the data plugin of Anthropic's knowledge-work-plugins GitHub repository.